**Thinking of trying `store.model_request_retention_days` at `0` on our self-hosted Claude Managed Agents server for a day. That only pauses the model-reply records, right?**

It does more than pause them. These records link each model reply to its session. A value of `0` stops the server from keeping new ones and also permanently deletes the existing ones from your database, usually within 2 hours of the last restart. Once they're gone, the server can't find the session behind a reply.

Database backups keep their own copies of the records, so the setting doesn't clear those. Upgrade every server to the latest release before you set it, since an earlier release fails to start with the setting.